**Choosing a version when creating Claude deployments for Claude Code in Azure**

Keeping Claude Code on a known model version in Microsoft Foundry starts when the Azure deployments are created. Whether the deployment is for Claude Opus, Claude Sonnet or Claude Haiku, pick one specific model version for it, and note the deployment name so that it can go into Claude Code's model variables later. The option to pass over at this step is the one labeled "auto-update to latest."